A performance tester wants to find the breaking point of a logistics MCP server. His plan is to use eight generator processes, step the load up in stages, write the results to a file, and run it all from the mcpdo connection he keeps open.

The MCP Inspector's `--load-workers <n>` flag has limits that change this plan:

- It works over HTTP and SSE only, since each worker opens its own session.
- `n` can't exceed `--load-concurrency` or `--load-requests`, so eight workers need a concurrency of at least 8.
- It can't be combined with stepped load, `--load-interval`, `--load-connections`, `--load-churn`, `--load-subscribe` or `--output`.
- mcpdo has no `--load-workers`, because its run happens inside the daemon on the connection it holds.

He can run multi-process tests with `mcp-inspector --cli`, one fixed load level per run, and leave `--output` off the command.